A university's Claude Enterprise administrator, Dr. Okafor, keeps two company-owned collections of add-ons: one mirrors a repository automatically, and the other is filled by hand. He wants his script to place a new grading helper in a particular collection, and he is not sure what happens if he specifies none.

These collections are plugin marketplaces, and Create Plugin (`POST /v1/organizations/plugins`) in the Claude Plugins API selects one through the optional `marketplace_id` field, an ID prefixed `marketplace_`. It must name an organization-owned `manual` marketplace, meaning one whose Plugins are uploaded rather than synchronized from a repository, so his mirrored collection is not a valid target. If he omits `marketplace_id`, the Plugin is created in the organization's library marketplace, an organization-owned `manual` marketplace that is created on first use. The Plugins API is for Claude Enterprise organizations only, not Claude Console organizations or those with HIPAA readiness enabled.